**Q: Does deleting a project document through the Compliance API come back empty, or is there a body I should parse?**

There is a body. When the Delete project document endpoint (`DELETE /v1/compliance/apps/projects/documents/{document_id}`) succeeds, it returns status 200 with a JSON object containing three fields: `id`, `claude_project_document_id` and `type`. The example response has this shape:

```json
{
  "id": "id",
  "claude_project_document_id": "claude_project_document_id",
  "type": "claude_project_document_deleted"
}
```

The `type` value confirms the deletion, and `claude_project_document_id` names the document that was permanently removed. The `id` field carries the same value but is deprecated, so parse `claude_project_document_id` in new code.